**Q: Who tracks advisor usage over a multi-turn session, Anthropic's server or my app?**

Your app does. For the Messages API's advisor tool (beta), through which an executor model consults a stronger advisor model, a conversation-level budget is enforced client-side. Keep a count of advisor calls, and once it reaches your limit, send later requests without the advisor tool in `tools`. Earlier `advisor_tool_result` blocks can stay in the message history.

One trap applies if you also send earlier thinking blocks back: removing the tool can then return a 400 error. Setting `prefix_mismatch_behavior` to `"drop_block"` avoids that error, so have it in place before the request that drops the advisor.